Qualified leads per 1,000 visitors, rather than just clicks or signups, is the yardstick one Claude marketplace plugin uses when it compares results for a WordPress site. The plugin that works this way is WordPress Lead Generation & CRO - Automations.app, where CRO means conversion rate optimization, and its listing names this rate as the basis for comparison.